**`redirectHost` in `inferenceVertexWorkforceOidc`**

`redirectHost` is an enum attribute of `inferenceVertexWorkforceOidc` in Claude Desktop on 3P with Google Cloud's Agent Platform (formerly Vertex AI). It sets the host of the Workforce Identity sign-in redirect and takes one of two values, `127.0.0.1` or `localhost`. Choose `localhost` only if the redirect URI registered at your identity provider specifies it. With that choice, the registered URI has the form `http://localhost:<port>/callback`.